**`input_transformations` in streaming responses**

`input_transformations` is the Claude API array that reports thinking blocks that were dropped, or that were invalid and let through. It requires the beta header `thinking-binding-controls-2026-08-01` and a model that supports thinking, such as `claude-opus-5-6`. In a streamed response, the array arrives inside the `message` object of the `message_start` event. A mid-stream fallback is the exception: after one, the final `message_delta` event carries the array that counts, so code should use that one instead.